**We're about to bring agents into our team's shared work, and I suspect our habits will need adjusting. Is there training that covers how the team itself should operate?**

Claude Academy has a course that addresses this: "Building Effective Human Agent Teams (Beta)". Among its learning outcomes is identifying the specific team norms that help multiplayer agents support your team effectively. Multiplayer here refers to AI use that looks like building a team of humans and agents, a step beyond single-player mode, where AI acts as an assistant that you ask for help with tasks. The course is written for team leads and innovators whose organizations already use AI in single-player mode, and it is currently labeled Beta.